Refusing Claude's requests to an otherwise reachable host such as `uploads.example.com` in Claude Tag calls for a block entry, a domain rule kept in a Bundle. Naming only the host covers all ports, all methods, and all paths. With the beta Claude Tag API, restricted to Claude Enterprise organizations, the Python SDK creates one when the Bundle's `capp_` ID, the hosts, and the `block` action are passed to `domains.create`.

```python
client = anthropic.Anthropic()

entry = client.beta.organization.claude_tag.bundles.domains.create(
    "capp_011CZkZjLP1cWxj5EtMmdgbq",
    match={"hosts": ["uploads.example.com"]},
    action={"type": "block"},
)
```